**Q: New here. How do I tell what role I have in my company's Claude Enterprise account?**

Look at the lower left corner of Claude and click your name or initials. Your role appears there, listed beside your organization's plan type.

Knowing it helps you work out what you can do with seats on an Enterprise plan. Owners and Primary Owners can purchase seats and open Organization settings > Organization and access. Admins and above can reassign members' seat types in Organization settings > Members. A custom role can purchase seats when its Billing permission is "Can manage."